**Reading the before and after of a parent organization setting**

Anthropic's Compliance API reports both sides of a change to a parent organization setting, so one record shows what the setting was and what it became. If the parent organization was renamed, for instance, the old name and the new name both arrive as strings in an entry whose type is `name`. Such entries make up the `updates` array of the `parent_organization_settings_updated` activity listed by `GET /v1/compliance/activities`. The state just before the change is in `previous_value`, and the state just after it is in `current_value`.